**Q: I'm an economist, not a biologist. Is there anything in Claude Science for me, and which option do I pick during setup?**

Choose **Claude Science: Research and analysis**. This set is the **Claude Science** plugin, and it is meant for any field of research. Its skills let you analyze data, check papers, and make figures with Claude in a chat.

Setup offers two sets of plugins, and you can add one or both. Research and analysis is the one you need in order to run an analysis, whatever your discipline. The other set, **Claude Science: Life sciences**, covers fields such as genetics, proteins, and drug research, and it can't be used without Research and analysis.